Two managers at a fast-growing company are arguing over why their reps keep answering email late into the evening. One blames poor time management. The other suspects the account load is simply too large for a working day.

Jared Sires's experience as an Anthropic account executive, described in Anthropic's June 5, 2026 article on how he rebuilt his team's workflows with Claude Code, fits the second view. His book of accounts quickly grew to 600 or 700. He had 10 to 15 customer calls a day while the list kept expanding, and he ended up at his desk answering customer emails until 9 or 10 p.m. every night. "It was almost impossible to manage my inbox," he said. "And doing outbound on top of that, you don't really know where to focus." That workload is what led him to Claude Code.